**The Anthropic organization's part in EFS on Google Cloud**

Although requests run through a Google Cloud project, a platform offering Enterprise Frontier Safeguards (EFS) on Claude models on Google Cloud (Google managed) also depends on its Anthropic organization. A platform here is a company that serves Claude to its own end customers. EFS is in beta, known as Preview on Google Cloud.

**Which organization qualifies.** It must be on the Claude Console at platform.claude.com and must have been created as a company. One created through Google Cloud Marketplace doesn't meet the prerequisite. Whoever performs the setup is Organization Admin there and also holds the Owner role on the Google Cloud project.

**Projects are linked to it.** Linking happens in Anthropic's Verification Portal at portal.anthropic.com, where the platform should first confirm which organization it is signed in to, since it has no way to unlink a project itself. The steps are these:

1. Open **Linked accounts** and click **Link account**.
2. Pick **Google Cloud** and type the project ID.
3. Run the gcloud commands on screen, then click **I've granted access**.
4. Select **Customer use** and click **Verify**.

**End customers are represented in it.** Each end customer has a separate user profile in the organization. Suppose a platform serves a furniture retailer and a travel agency. Requests for both pass through the same Google Cloud project, yet each request for the retailer carries the ID of the retailer's profile, and each request for the agency carries the agency's. If an issue arises with one of the two, it can be isolated from the other.